**An error when overwriting an unread file in Claude Code**

Overwriting an existing file that Claude hasn't yet read in the current conversation ends in an error when Claude Code runs on Claude Haiku 4.5, Claude Opus 4.6, or an older model. For these models the prior read is always mandatory. The check belongs to the Write tool, which replaces a file with the full content provided.